# Worked Example: Adding Bash and Browser Tools Mid-Conversation with the Beta Claude Messages API

An assistant starts a conversation without shell or browser access and gains both later. The beta Claude Messages API handles this with `tool_addition`, a block that offers a tool to the model from that point onward. Under the `inline-tools-2026-09-15` beta, the block's `tool` can be a `tool_definition` whose `definition` is the same object that a `tools` entry holds. Bash tools, code execution tools and the browser toolset all qualify as `BetaToolUnion` kinds.

**Step 1: add bash.**

```json
{
  "type": "tool_addition",
  "tool": {
    "type": "tool_definition",
    "definition": {"type": "bash_20250124", "name": "bash", "strict": true}
  }
}
```

`strict` is one of five optional fields on both `bash_20241022` and `bash_20250124`. The other four are `allowed_callers`, `cache_control`, `defer_loading` and `input_examples`. `strict` and `defer_loading` are booleans, and `input_examples` is an array of maps.

**Step 2: add the browser family.**

```json
{
  "type": "tool_addition",
  "tool": {
    "type": "tool_definition",
    "definition": {"type": "browser_toolset_20260801", "configs": {}}
  }
}
```

An empty `configs` has the same effect as `null` or no `configs` at all: each member of the family uses its defaults. Overrides go in by member name, only for members that need them. Had `configs` disabled a member, the model would receive the family's tool with that member taken out of its schema.

**Step 3: keep the tools through compaction.** A compaction block summarizes earlier context, and its `tool_changes` can contain `tool_addition` entries with inline definitions like these. Send them back unchanged with the block.